**Is `anthropic-version` mandatory when I get an RBAC Group?**

I've been building against the Claude API for a while and assumed every call must carry a version header. Is that true for retrieving an RBAC Group, and what value would I send?

**Answer:** On the Get RBAC Group endpoint (`GET /v1/organizations/rbac_groups/{rbac_group_id}`), `anthropic-version` is an optional header of type string, so it is accepted but not marked as required. Anthropic's example request for this endpoint does include it, with the value `2026-10-21`:

```bash
-H 'anthropic-version: 2026-10-21'
```

Keep in mind that this is one of the beta organization endpoints and that the RBAC Groups API serves Claude Enterprise organizations only.